To say which MCP tunnel's connection token it wants, a client puts the Tunnel's ID into the URL as the string `tunnel_id`, the only path parameter in the request. An `anthropic-beta` header goes along with it, while `anthropic-version` may be included or omitted. These are the inputs of Reveal Tunnel Token (`POST /v1/organizations/tunnels/{tunnel_id}/reveal_token`), a deprecated Claude Admin API endpoint that `/v1/tunnels` on the Claude API replaces and that is due for removal after its migration window.